A user researcher is preparing a workshop on measuring AI features. He needs a case where customers themselves judged whether new explanations were more useful than what came before.

Intuit's TurboTax fits. After powering its federal tax explanations with Claude, Intuit saw an increase in customer ratings on helpfulness. The baseline was previous experiences that weren't powered by Claude, so the comparison is between Claude-powered and non-Claude experiences.

The explanations being rated are the simple accounts of tax calculations that customers get during federal tax reviews, where they see a summary of their return. The finding appears in Anthropic's case study on Intuit, which reports higher ratings without giving a figure for the increase. On his slide, the researcher can show the measure, the baseline and the direction of change.